The `/financial-statements` skill in Anthropic's finance plugin specifies five outputs: a formatted income statement with comparisons, a key metrics summary, a material variance listing with investigation flags, suggested follow-up questions for unexplained variances, and an offer to drill into any specific variance with `/flux`. Its table of material variances, those requiring investigation, has six columns: line item, dollar variance, percentage variance, direction, preliminary driver and action.